**Briefing for engineering leaders: four answers from Anthropic's AI-native SDLC article**

On December 17, 2026, Anthropic published "The path to an AI-native SDLC: where and how to start," by Louis Claxton, Reshmi Krishna and Bernard Park. An AI-native SDLC is a software development lifecycle in which every stage, from plan to maintain, is fully enabled by AI. The article, which concerns Claude Code, ends with answers to frequent questions. Four of them bear on planning.

**Existing tools can stay.** A team that already tracks work elsewhere is not required to shift it all to markdown in git, and the two can run side by side. Each artifact, a spec or a ticket for example, needs a single source of truth, with the two copies linked. The first link to build is the one from each record to its commit.

**Agent readiness has two parts.** For agents to read and check a codebase, they need context about the code, and they need deterministic checks that reveal whether their work is correct. Tests and lint rules are examples of such checks.

**Very old code is the hardest case.** That is how the authors rank a decades-old codebase among the cases they see. They advise against beginning with the most fragile system. A small task is the better entry point, and they suggest test coverage, on-call triage or one migration.

**Reading code may become optional for some of it.** Asked whether engineers will ever stop reading code, the authors say that for some code they probably will. Assembly is their comparison: few engineers read it today, and some source code can follow the same path. They add that no one answer fits everyone, and that each organization and team should decide based on its needs.